"Ship Your First Managed Agent", a workshop sample in Anthropic's cwc-workshops repository, was tested with specific versions of two Python packages, and its `requirements.txt` pins both of them:

```
anthropic==0.116.0
streamlit==1.46.1
```

Running `pip install -r requirements.txt` during setup therefore installs the tested versions. The workshop is licensed under Apache 2.0.